**Self-check: five claims about threshold compaction, true or false**

Threshold compaction is the beta Messages API feature (`compact-2026-01-12`) that replaces older context with a summary, returned in a `compaction` block, once input tokens reach a trigger.

**1. Counting tokens can start a compaction.** False. `/v1/messages/count_tokens` honors the `compaction` blocks already in the prompt and never creates a new one. Its result is the effective count after earlier compactions.

**2. One count call reports both the current and the original size.** True. In Python:

```python
count_response = client.beta.messages.count_tokens(
    betas=["compact-2026-01-12"],
    model="claude-opus-5-6",
    messages=messages,
    context_management={"edits": [{"type": "compact_20260112"}]},
)
```

`count_response.input_tokens` is the current figure, and `count_response.context_management.original_input_tokens` is the original one.

**3. A small `max_tokens` affects only the reply.** False. On a request with the `compact_20260112` edit it also limits the length of the summary, which is the reason to choose something generous such as 16000.

**4. The API can discard stale thinking blocks for you.** True, with conditions. Thinking blocks kept after a summary can fail the prefix check on models with preserved thinking. Setting `prefix_mismatch_behavior` to `"drop_block"` in the thinking block binding settings, together with the `thinking-binding-controls-2026-08-01` beta header, has the API drop them. Claude Sonnet 5.5 and Claude Haiku 5.5 support this only under `thinking: {"type": "adaptive"}`; with another thinking setting on those two models, remove the blocks yourself.

**5. That setting has one spelling in every SDK.** False. C# and Go use `PrefixMismatchBehavior`, and Java and PHP use `prefixMismatchBehavior`.